# Lecture notes: fallback lookup in MCP tool settings

**Setting.** The Claude Messages API's MCP connector (beta) links a request to remote Model Context Protocol servers. Each server gets one `mcp_toolset` object in `tools`, and that object determines two booleans for every tool on the server.

* `enabled` says whether the tool is on. Its system default is `true`.
* `defer_loading` says whether the tool's description is withheld from the model initially, for use with the tool search tool. Its system default is `false`.

Either one can be written once for the whole set in `default_config`, or for a single tool under that tool's name in `configs`.

**The lookup.** To find one field's value for one tool, check three places in order and stop at the first that sets it:

1. the tool's entry in `configs`
2. the toolset's `default_config`
3. the system default

**Base case.** Suppose neither optional object is present:

```json
{"type": "mcp_toolset", "mcp_server_name": "google-calendar-mcp"}
```

Every lookup reaches step 3, so all tools are enabled and none is deferred.

**Partial layers.** Now add one value at each upper layer:

```json
{
  "type": "mcp_toolset",
  "mcp_server_name": "google-calendar-mcp",
  "default_config": {"defer_loading": true},
  "configs": {"search_events": {"enabled": false}}
}
```

For `search_events`, the `enabled` lookup ends at step 1 with `false`. Its entry says nothing about `defer_loading`, so that lookup continues to step 2 and finds `true`.

For any other tool, step 1 has no entry. The `defer_loading` lookup ends at step 2 with `true`, while `enabled` is absent from `default_config` and falls to step 3, giving `true`.

A `configs` entry therefore replaces only the fields it contains, and a single tool can draw its two values from two different layers.